Maintaining a TypeScript integration that still calls a Claude model from before Opus 4.6 and Sonnet 4.6 means using the budgeted style of thinking. Adaptive thinking is the setting for Fable, Mythos 5/5.1/5.2, Opus 4.6+ and Sonnet 4.6+, while models that predate that group turn thinking on with an explicit type and a number of tokens. On the Claude API, that older configuration is `thinking: {type: "enabled", budget_tokens: N}`, where the developer supplies the number `N`.